"Make it thorough and professional" is the only quality bar a camping-gear shop's developer has written for his agent's competitor report, and nothing in that sentence can be checked.

Outcomes in Claude Managed Agents grade each iteration against a rubric, and a text rubric can simply be a Markdown list of checkable criteria. A starter version in Python, meant to be tuned:

```python
STARTER_RUBRIC = """# Report rubric - starter, tune the criteria
- Output is a single `report.md` in /mnt/session/outputs/
- Every claim cites a source URL
- Includes a summary table with one row per competitor
- Prices are current as of the run date and each row says where it was read from
- No placeholder text, TODOs, or empty sections remain
"""
```

The string goes into a `user.define_outcome` event as `"rubric": {"type": "text", "content": STARTER_RUBRIC}`, sent with `client.beta.sessions.events.send` in place of `user.message`. The agent revises until the report passes. The current-prices criterion requires `web_search` and `web_fetch` enabled on the agent and, under `limited` networking, the sites listed in `allowed_hosts`.